A clinical operations manager planning a new study worries that a single registry will miss competing studies registered in other parts of the world. TrialCore, the clinical trial collection in the Amass Connector for Claude, draws on more than one registry. According to the Amass listing in the Claude marketplace, TrialCore holds 1.2M+ clinical trials from ClinicalTrials.gov and from international registries: ChiCTR, CTRI, EU-CTR, JPRN, IRCT and more. Amass also says that the trials are linked to drugs, diseases, publications and regulatory outcomes, so a trial record does not stand in isolation from the drug it tests or the papers about it. The manager's question falls to the tools `search_amass_trialcore_records` and `get_amass_trialcore_record`.